**Apollo connector for Claude: which buying signals, and where do they come from?**

Three kinds of signal are named in the Apollo.io listing in the Claude marketplace: hiring, funding, and headcount growth. The connector surfaces them from two places, company data and job postings. Headcount growth refers to an increase in a company's number of employees. These signals are central to how the connector is presented, since its tagline begins "Find leads by hiring and funding signals." The listed tools include `apollo_get_job_postings`, and funding, hiring, and headcount growth also serve as criteria when searching Apollo's database for companies.